The `/claude-api latency-optimize` workflow offers three answers to the question of whether a Claude application's cost per task can go up. "No extra cost" is the default and keeps total cost per task at or below today's. "Up to double today's cost" keeps total cost per task within twice today's. "No cost limit" makes latency the priority, whatever it costs per task. Under the default, a paid option counts only if savings elsewhere cover it.